A developer building an agent on the Claude API needs a first model to try before any measurements exist. For most agent workloads, that first try should keep the effort level at its default, and its results should be measured on the developer's real tasks. The model to begin with is whichever Claude Opus version is newest; of the models in Anthropic's cost measurements, that is Claude Opus 5.5.